**A variant breaks a hard requirement. Does trade-study-report rank it last or throw it out?**

It is disqualified. The variant manifest contract in the claude-for-manufacturing plugin (GitHub repository anthropics/claude-plugins-official) says that the `trade-study-report` skill checks constraint compliance separately from scoring. Constraint compliance is the question of whether an option meets the hard requirements, while scoring rates options against the criteria and weights in the trade study matrix.

In the contract's words, an option violating a hard requirement is "disqualified, not low-scoring". Giving such an option a poor score and leaving it in the comparison blends the two steps, and the contract describes mixing them as a common error.